`status.reason.type` on a Safety Case is set to `responded` after a successful response through the Safety Cases API (beta). When an organization sends its findings on a case and the API answers with a 200, the body is the Safety Case, now closed, with that value in place. This confirms that Anthropic has received the response.